A department head ends each day with a pile of direct messages, and answering any one of them means checking her calendar, a shared folder and notes from an old call. She asks how other executives have cut that lookup time.

Steve Klementowski, VP of AI at the cybersecurity company Cyera, ran a Claude workflow for this, as Anthropic's Cyera case study reports. His DM triage reads his Slack messages and checks whether he has already replied. It then researches his calendar, Google Drive, Notion, past call recordings and Snowflake, and drafts responses that he sends with a click. Klementowski remains the one who sends each reply. The case study says the workflow saved up to 30 minutes per run.